# The eight statuses of an MCP Specification Enhancement Proposal

A Specification Enhancement Proposal (SEP) is the design document used to propose a feature or process change for the Model Context Protocol (MCP). Each SEP carries a `Status` value, and most values are set by the sponsor, the Maintainer or Core Maintainer who acts for the group backing the proposal.

**Review stages.** A SEP in `draft` has a sponsor, its pull request is ready for review, and informal review happens in PR comments. At `in-review`, the proposal sits in the SEP review queue or on the Core Maintainer agenda for formal review. The sponsor sets both values.

**The decision.** The Core Maintainers decide, and the sponsor records the result afterward. `accepted` means approved but unfinished: the specification text, the reference implementation and conformance are still awaited. `rejected` means that the Core Maintainers declined the proposal.

**End states.** `final` marks a SEP whose artifacts are all complete and whose PR is merged. `superseded` marks one that a newer SEP has replaced. Both come from the sponsor. `withdrawn` means that the author withdrew the proposal, and either the author or the sponsor can set it.

**No sponsor.** The Core Maintainers set `dormant` on a SEP that has gone 180 days without a sponsor, and its PR is closed. A dormant SEP has not been rejected. Finding a sponsor and reopening the PR revives it, and it returns to `draft`.

| Who sets it | Statuses |
| - | - |
| Sponsor | `draft`, `in-review`, `final`, `superseded` |
| Sponsor, after the Core Maintainer decision | `accepted`, `rejected` |
| Author or sponsor | `withdrawn` |
| Core Maintainers | `dormant` |